**Q: The approval prompts in Claude for Manufacturing make sense for quotes and reports, but a connector is plumbing. Surely it can write back to our systems without asking?**

It can't. The custom-connector skill says a connector gets no exception for being infrastructure rather than a skill output, and it applies the same draft-and-approve rule as the rest of the plugin. Its wording is that a write path "is never assumed, only granted." A connector is read-only by default. When a write is needed, the skill has Claude propose it and name its scope, and the write proceeds only on explicit approval.